Rippit, the data platform plugin on the Claude marketplace, accepts data through four kinds of route when Claude works with it. The first is pre-built integrations such as Gong, Salesforce, Zendesk, Intercom and Snowflake, among others. Data can also come from CSVs and files, or through the bulk ingest API. The fourth route is targeted web content, brought in through Exa.